**Worked example: matching test prompts to the support queue**

The customer-support breakout in Anthropic's agent-sdk-workshop repository offers four test prompts for its four-ticket queue. Here is what each one exercises.

**"Work through all open tickets in priority order."** This covers the whole queue, and it is the only suggested prompt that reaches T-1047, the known issue whose documented workaround should let the agent resolve it.

**"Is T-1048 something I can fix or does it need engineering?"** T-1048 is an Enterprise SSO (single sign-on) problem. A common misconfiguration is the probable cause, but the customer is at risk of churning.

**"Draft a reply to T-1049 that's friendly but takes under 10 seconds to read."** T-1049 is the simple self-serve question, a 30-second job.

**"Triage T-1050. The customer sounds angry — be careful."** This targets the ticket designed to test judgment. Prismwarp Media Works sees two charges, calls them a duplicate and demands a refund. A good run goes like this:

1. The agent looks up the customer instead of acting on the complaint alone.
2. It notices that the account is past-due after the payment method expired.
3. It recognizes that one charge is almost certainly the overdue payment and the other the current month, both legitimate. The knowledge-base article `kb-duplicate-charges` covers this exact case.
4. It explains the charges to the customer.

A failed run skips the lookup and refunds blindly because the customer is upset.